**Long-running Claude agent, big test suite. What do I put in the prompt so the tests stay intact?**

State plainly that the tests matter, and give the reason. For Claude tasks that run across multiple context windows, Anthropic suggests a reminder such as this one:

```text
It is unacceptable to remove or edit tests because this could lead to missing or buggy functionality.
```

The sentence rules out two things, removing tests and editing them, and it explains the cost: functionality could end up missing or buggy. It goes together with asking Claude to write tests before starting work and to track them in a structured file such as `tests.json`.